The cold-start-interview skill in Anthropic's commercial-legal plugin tells Claude to record where executed contracts are kept, with different details for each type of storage. For a CLM (contract lifecycle management system), Claude notes the system name and what the "executed/signed" status is called there. For Drive or SharePoint, it notes the exact folder path or shared link. For scattered storage or no single location, it notes "manual upload," and in that case the agent prompts the attorney each time it runs.